**An outdated Claude Code build and the plugin eval command**

A Claude Code installation released before `claude plugin eval` became generally available refuses to run plugin eval suites. The remedy has two steps: upgrade with `claude update`, then retry the command from a newly started session. Plugin evals need v2.1.269 or later, and `claude --version` shows what is installed. The text that signals this situation is "plugin eval is currently in early access".

```bash
claude --version
claude update
```